**If my Messages API request has no effort setting at all, what does Claude use? Is it one value across the board?**

Each model has its own default for `output_config.effort`, the setting that trades thoroughness against token use. Claude Opus 5.5, Claude Sonnet 5.6 and Claude Haiku 5.5 fall back to `medium`. Claude Fable 5.1, Claude Fable 5, Claude Opus 5, Claude Opus 4.8 and Claude Opus 4.7 fall back to `high`.

For most of these models the default doubles as the recommended place to begin testing. The exceptions are Claude Opus 4.8 and Claude Opus 4.7: for coding and agentic work, start them at `xhigh`, which you have to request yourself. These values describe the Messages API. In Managed Agents, the default differs for some models.